An operations analyst named Sofia works at a company on Claude's Team plan. She set a Google Drive tool to run without prompts, yet Claude still stopped to ask before creating a file. Her colleague can't select some approval choices at all, and both suspect something is broken.

Both experiences fit how the Google Drive connector works on Team and Enterprise plans. On those plans, Claude can still ask before it makes a change, even when the tool's permission is **Always allow** or **Permission mode** is **Auto**. Sofia can read the request and select **Allow once** to approve that change.

Her colleague's case has a different explanation. On Team and Enterprise plans, an Owner or Primary Owner can limit members' approval choices for the connector, so those are the people to ask about an unavailable option.